Which parameters a tool function takes, and what type each one has, is written down separately for every tool that Claude is offered in the Claude Academy course "Claude with Amazon Bedrock". That written definition is the tool's JSON schema. The Python reminder project has three functions and so three schemas, and it is the schemas that are listed in the `tools` array sent to Claude:

```python
tools=[
    get_current_datetime_schema,
    add_duration_to_datetime_schema,
    set_reminder_schema
]
```